**Q: I administer Claude for an organization with zero data retention for Claude Code. Does that coverage extend to Claude Whiteboards?**

It doesn't. Claude Whiteboards is in beta, and at launch it has these data-control limitations. In organizations with zero data retention for Claude Code, whiteboards are available in chat and Cowork, but they aren't covered by zero data retention. In those organizations, the feature isn't available in Claude Code.

A separate, broader restriction applies to HIPAA-ready configurations. At launch, Claude Whiteboards isn't available to organizations with a HIPAA-ready configuration.